Ten tools can be grouped by how they are named. Three begin with "search": `search_docs`, `search_entities` and `search_insights`. Three begin with "get": `get_entities_from_insight`, `get_filter_options` and `get_insights_from_entity`. Two end in "to_insight": `framework_to_insight` and `text_to_insight`. The remaining two are `data_library` and `ontology`. Together they make up the toolset of the Carbon Arc MCP Server in the Claude marketplace.